**Q: System prompt, user message and reply are all mashed into one huge block in the Transcripts tab. Is the claude-api skill's full eval viewer buggy?**

Look at your runner first. The tab renders whatever the runner's trace writer (the code that saves each conversation) emits, and a single giant blob signals the wrong format. Missing turns and literal `{"type": "tool_use", ...}` JSON are symptoms of the same fault.

Correctly formatted traces show the system prompt as a collapsible card, user and assistant turns as distinct bubbles, and tool calls and results as their own cards. Fix the trace writer, rebuild the report, and click into at least two examples to confirm. Running `build-report.mjs <flow> --check` lints the traces without rendering.